A developer at a veterinary clinic chain maintains the online intake forms that pet owners fill out, and those forms live in Form.io. She wants Claude to have reference material for the platform's API and for the JSON that defines each form.

The Form.io plugin in the Claude marketplace addresses both needs. It bundles two things: the Form.io MCP server and a skill library. The skill library covers every endpoint in the Form.io API, and the plugin also provides form JSON schema guidance for generating and editing Form.io forms and resources. The API coverage speaks to her scripting work, while the schema guidance applies when she creates or changes a form definition. To get it, she opens the Form.io listing at https://claude.com/marketplace/plugins/form-io and selects "Add to Claude."